# Code review: turning off telemetry on a Claude Code self-hosted runner

**Context.** The team runs a Claude Code self-hosted environment (public beta, Team and Enterprise plans), where a runner process executes cloud sessions as child processes on the team's hosts. The change is titled "Turn off telemetry to Anthropic". It removes `CLAUDE_CODE_ENABLE_TELEMETRY` from the runner's environment and adds this line:

```
CLAUDE_CODE_DISABLE_FEATURE_FLAGS=1
```

**Comment 1: the added line doesn't do what the title says.** This variable disables feature-flag fetching and nothing more. Telemetry remains on unless `DISABLE_TELEMETRY` is set too. If you keep the line for its real purpose, confirm that the runners are on Claude Code v2.1.319 or later, which it requires.

**Comment 2: the removal targets the wrong telemetry.** `CLAUDE_CODE_ENABLE_TELEMETRY` switches on OpenTelemetry export to our own collector. It has no control over Anthropic's analytics, so deleting it changes nothing about what sessions send to Anthropic. Please restore it.

**Comment 3: use the general controls.** The session children send operational telemetry to Anthropic until we turn it off. The Claude Code variables that apply to them are `DISABLE_TELEMETRY`, `DO_NOT_TRACK`, `DISABLE_ERROR_REPORTING`, and `CLAUDE_CODE_DISABLE_NONESSENTIAL_TRAFFIC`. For this change, add `DISABLE_TELEMETRY`.

**Comment 4: the location is right.** Telemetry variables belong on the runner process, which is where this change edits them. You asked whether environment variables from the server could override ours. The runner re-asserts the operator's telemetry variables after it applies the server-provided ones, so our setting takes precedence.

**Verdict:** changes requested.